**Q: The `endpoint_url` on my Anthropic telemetry destination has no `/v1/traces` at the end. My understanding is that the API adds it when delivering. Is that correct?**

Yes, with one exception. In the `anthropic_telemetry_destination` data source of Anthropic's Terraform provider, `endpoint_url` is the base URL of the destination's OTLP/HTTP endpoint, returned exactly as registered. On delivery, the API appends the per-signal path, such as `/v1/traces`. The exception is a destination that has `traces.endpoint_url` set. That nested attribute is the full URL that the API posts traces to, and when it is set the path is not appended. When `traces.endpoint_url` is `null`, traces go to `endpoint_url` with `/v1/traces` appended.